On Monday morning a client service associate has five annual reviews to prepare for the week. For each household he opens one system for contact history, another for the accounts, a third for performance figures, and then hunts for what was said last time.

Claude for Financial Advisors, an Anthropic offering, handles this gathering step. Claude prepares a client review by pulling from four places: the firm's CRM, its custodian, its portfolio reporting and its meeting notes. It can do so because the offering connects Claude to the tools the firm already runs on, and meeting prep is one of its ready-made workflows. Anthropic's on-demand webinar "Inside Claude for Financial Advisors" shows how Claude pulls from these systems to prep a review, and it covers which of a firm's tools connect today, which the associate would want to check against his own.